Where does the reasoning level go? The developer of a sailing-race tactics coach has placed it beside the assistant's name and instructions in her draft config, along with a speed setting, and the layout looks wrong to her.

In Claude Managed Agents (beta), these are not top-level agent fields. `speed`, `effort` and `inference_geo` all belong inside `model`, which takes two forms. The short form is a model ID string such as `"claude-opus-5-6"`. The object form puts the ID under `id` with the settings alongside it. In the Python SDK, with `client` already set up:

```python
agent = client.beta.agents.create(
    name="Race Tactics Coach",
    model={
        "id": "claude-opus-5-6",
        "speed": "standard",
        "effort": "high",
        "inference_geo": "global",
    },
)
```

Any `model` field she omits, such as `effort`, gets a default that the create response fills in.